An interface delivered by a Model Context Protocol (MCP) server needs a channel for talking to the host application that shows it. Reusing what MCP already has, such as its type definitions and SDKs, avoids inventing a separate protocol, and capabilities like timeouts and errors come along with it. That reasoning led the MCP Apps extension to adopt MCP's own JSON-RPC for UI-to-host communication. The decision appears in SEP-1865 (created 2025-11-21), a Final proposal kept as a historical record; authoritative requirements live in the current MCP specification.